A field-service app helps technicians repair boilers. Each Claude API request carries the entire manufacturer's manual, definitions for dozens of tools, and a very large photo from the technician's phone. The developer has a feeling that much of this is dead weight and wants to put a number on it.

Trimming such input is called input-token hygiene, one of the free wins that lower cost without lowering output quality. Its savings ceiling, the most it could save, is the share of input spend going to reference material, tool schemas or oversized media that hygiene changes would remove or defer. He attributes input spend to the manual, the tool definitions and the photos, then counts only the portion that could be dropped or put off until needed. If he has only app-side `usage` logs, he quotes that ceiling as a percentage of the current bill.